**Q: I live in Claude Code in my terminal and I can't find any way to trigger my limit reset there. Does the reset not cover Claude Code?**

It does cover Claude Code, but you have to trigger it elsewhere. The "Reset for free" button isn't currently available in Claude Code in the terminal or IDE. Open Claude in a browser, Claude Desktop or the mobile apps, go to Settings > Usage, click "Reset for free" in the Limit resets section, and confirm. Usage limits are shared across your Claude account, so whatever usage the limit reset restores also applies in Claude Code. Limit resets are given occasionally to eligible plans and can't be undone once used.